**`tasks/list` and the scoping problem**

`tasks/list`, a method of the experimental tasks in the Model Context Protocol `2025-11-25` specification, has no definable scope according to SEP-2663 (created 2026-04-27). Tasks could once be bound to a session, but SEP-2567 removes sessions from the protocol, and a server has no other natural scope it can define unilaterally. Task IDs can be unguessable handles that a server recognizes one at a time. Without additional state, however, servers cannot reliably correlate two unrelated handles to the same caller.